# Troubleshooting: Tool Calls in the Anthropic Go SDK

A tool is a function that your Go program offers to Claude through the Claude API. Claude requests it with an `anthropic.ToolUseBlock`, and your code replies with a tool result block.

**A slice of `anthropic.ToolParam` won't go into `Tools`.**
The `Tools` field of `anthropic.MessageNewParams` takes `[]anthropic.ToolUnionParam`. Wrap each definition through `OfTool`. Here `schema` is the tool's `anthropic.ToolInputSchemaParam`:

```go
toolParam := anthropic.ToolParam{
	Name:        "get_coordinates",
	Description: anthropic.String("Returns latitude and longitude for an address."),
	InputSchema: schema,
}
tools := []anthropic.ToolUnionParam{{OfTool: &toolParam}}
```

**You can't get the arguments into a struct.**
Unmarshal the raw JSON of the input, where `variant` is the block typed as `anthropic.ToolUseBlock`:

```go
err := json.Unmarshal([]byte(variant.JSON.Input.Raw()), &input)
```

**It's unclear which ID the result needs.**
Use the ID of the tool use block being answered. With `b` holding the marshaled output, the call is `anthropic.NewToolResultBlock(block.ID, string(b), false)`.

**The follow-up request is missing Claude's turn.**
Each call sends the `messages` slice as the conversation, so the response has to be added to it before the results are:

```go
messages = append(messages, message.ToParam())
// run the tools and fill toolResults
messages = append(messages, anthropic.NewUserMessage(toolResults...))
```

`toolResults` is a `[]anthropic.ContentBlockParamUnion`, and it travels back as a user message.

**The loop never stops, or stops after one call.**
Wrap `client.Messages.New` in a `for` loop, start each pass with an empty `toolResults`, and break only when a response produced nothing to send back:

```go
if len(toolResults) == 0 {
	break
}
```